Here is a Python helper that takes a stored conversation, asks Claude Opus 5.6 to summarize it, and prints why the call stopped. The limit of 16,000 tokens leaves space for a long summary plus any thinking.

```python
import anthropic
from anthropic.types.beta import BetaMessageParam

client = anthropic.Anthropic()

def summarize(history: list[BetaMessageParam]):
    response = client.beta.messages.create(
        model="claude-opus-5-6",
        max_tokens=16000,
        betas=["compact-2026-09-04"],
        messages=history,
        compaction={"type": "summarize"},
    )
    print(response.stop_reason)
    return response
```

The `betas` and `compaction` arguments together make this an on-demand compaction request, a beta feature of the Claude API.